Spend per API key, spend per workspace and the share of traffic on the batch tier are unavailable from usage and cost reports when the organization is a Claude Enterprise one, because the key, workspace and service tier splits are not offered there. If the plan is seat-based, the numbers in the usage report and in the cost report cover usage credits and nothing else. Both limits belong to the Usage and Cost Analytics API.